`vouch-stage` is a subagent in Vouch, a plugin in the Claude plugin marketplace, and it executes one stage of a vouch pipeline. It reads the stage description from `pipeline.md` and runs whatever that stage requires, which may be an LLM call, a tool invocation or a computation. It then writes the result as JSON.